Does an NDA protect only marked material or everything disclosed? What marking does it require, and what window does it give for confirming oral disclosures? Claude is directed to compare these terms with the team's playbook position and to ask whenever the playbook doesn't speak to one of them. They make up the Definition of Confidential Information check in the nda-review skill of Anthropic's commercial-legal plugin.